**`status: error` in a Claude eval runner**

`status: error` is how an eval runner for a Claude app should record a case whose API call failed. The runner is the script that executes the app on each input and writes a result row.

```
status: error    # correct record for an API error
grade: 0         # wrong record for an API error
```

To verify the behavior, induce an API error before the full run and read what the runner wrote for that case.